While tuning an agent that reconciles a bakery chain's supplier invoices, a developer keeps pressing the up arrow to rerun the same request and see whether anything new has happened. They would rather leave a terminal open and watch the work scroll by.

Claude Managed Agents (beta) offers a stream for this. A session's events are available as server-sent events (SSE) at `/v1/sessions/$SESSION_ID/events/stream`, so one open request delivers them as they occur. Over raw HTTP, the developer calls it with `curl -N` and the four common headers: the content type, the API key, the API version `2026-10-21` and the beta name `managed-agents-2026-04-01`.

```bash
HEADERS=(
  -H "Content-Type: application/json"
  -H "x-api-key: $ANTHROPIC_API_KEY"
  -H "anthropic-version: 2026-10-21"
  -H "anthropic-beta: managed-agents-2026-04-01"
)

curl -N https://api.anthropic.com/v1/sessions/$SESSION_ID/events/stream \
  "${HEADERS[@]}"
```

Status changes and agent messages then appear in the terminal.